**Remote sessions in the Compliance API**

The Compliance API lets Claude Enterprise organizations retrieve transcripts of the sessions their users run in Claude apps and agents. A session is one conversation with Claude. The remote session endpoints cover work done in the cloud. Cowork sessions started on claude.ai web or mobile and Claude Tag sessions started in Slack run in Anthropic-managed environments. Claude Tag sessions can also run on a self-hosted runner pool, and the same endpoints return them.

Two endpoints divide the work:

- `GET /v1/compliance/apps/sessions/remote` lists session metadata.
- `GET /v1/compliance/apps/sessions/remote/{session_id}/messages` returns the transcript of one session.

Each endpoint requires a Compliance Access Key with the `read:compliance_user_data` scope. A call to either one is counted twice: against the rate limit shared across the Compliance API, and against a second request budget that is specific to the remote session endpoints.

The `product_surface` field on a listed session says which product created it. It is a string or `null`, with these values:

- `cowork_remote` marks Cowork sessions in the cloud. This includes sessions started on claude.ai web or mobile and cloud runs of Cowork scheduled tasks.
- `claude_tag` marks Claude Tag sessions started in Slack.
- `claude_projects` marks sessions in the new projects experience.

New product surfaces and new session statuses will ship over time. A handler should therefore pass through any `product_surface` or `status` value that it does not recognize, and it should ignore fields it does not expect, so that the integration keeps working.